Priya maintains a billing service and kicks off a cloud session from her laptop's checkout. Claude Code stops and prints a long message that seems to describe two problems at once:

```text
Could not upload repo bundle (<error>). The GitHub App preflight failed transiently (network or service hiccup) — retry in a moment to start from GitHub instead
```

It does describe two. First, Claude Code couldn't build or upload the bundle of her local repository, and the opening words say what stopped it. Second, before that upload Claude Code had checked whether the cloud service could clone the repository from GitHub. That check, the preflight, returned no definite answer. It ended in an error that a retry could clear, such as a network error, a timeout or a temporary server error. Priya sees this message because both steps failed together.